Claude Haiku 5.5's system card, published by Anthropic, records the safety evaluations of the model and the deployment decisions made for it. The document is hosted on Anthropic's website at https://www.anthropic.com/document/claude-haiku-5-5-system-card. It concerns the model released on October 7, 2026, which developers call as `claude-haiku-5-5` on the Claude API.